`review-cases/` and `review-responses/` are two of the Safety Case folders in a customer-owned bucket for Enterprise Frontier Safeguards (EFS), a Claude Platform beta. Both sit inside a folder whose name is your Anthropic organization ID, which is where Safety Case files go. Example paths look like this:

```text
<organization ID>/review-cases/<id>.json
<organization ID>/review-responses/<case_id>.json
```

The first segment is always the ID of the Anthropic organization, so substitute yours when you look for these files in the bucket.